# Syntax validators in code-based grading

A syntax validator, in the Claude Academy code-based grading pattern, is a Python helper function that checks whether code generated by Claude is valid. It strips the output with `text.strip()` and tries to parse the result as the expected format. Successful parsing returns 10, a perfect score, and a parsing error returns 0. The pattern has three validators, one each for JSON, Python and regex, and the JSON one shows the shape they share:

```python
import json

def validate_json(text):
    try:
        json.loads(text.strip())
        return 10
    except json.JSONDecodeError:
        return 0
```